Nothing to generate, nothing to paste into a config file, nothing to rotate later: that describes Claude API access through a short-lived access token tied to a single workspace. Three authentication methods give code a token of this kind in place of a key. They are App Attest, CLI sign-in and Workload Identity Federation. The fourth method, the Developer API key, is a secret that you create yourself.